# Questions about MessageDisplay hooks that seem to misbehave in Claude Code

`MessageDisplay` is the Claude Code hook event that lets a handler replace assistant message text as it is displayed. These answers cover behavior that is often mistaken for a bug.

**Why has terminal output become sluggish since I added the hook?**
In the terminal, Claude Code holds back every batch of lines until your hook returns. Any time the hook spends is time the reader waits, so remove slow work from it.

**Why does unmodified text sometimes appear?**
A failed or timed-out hook causes Claude Code to display the original text. This event's default timeout is 10 seconds.

**Can I limit the hook to certain messages with a matcher?**
No. The event has no matcher support and fires for all assistant messages that stream text.

**Why was there no call for one of Claude's responses?**
Messages containing no text don't trigger the event. A response consisting only of tool calls is the usual example.

**Why are tool results and my own prompts unaffected?**
Only assistant message text is passed to the hook. Tool output and whatever you type are rendered without changes.

**Why do I get a single call under `claude -p`?**
Non-interactive runs, which include `claude -p` and Agent SDK queries, call the hook once per assistant message instead of once per batch of lines. That call comes after the message completes, with `index` equal to `0`, `final` equal to `true`, and the full message in `delta`.

**Does my hook lose text in that mode?**
It does not. Gathering the `delta` values for a message yields identical total text in interactive and non-interactive runs.